**Q: If Claude Managed Agents handles the hosting and plumbing, what do teams actually end up working on?**

According to Anthropic's Applied AI team, the time that teams used to spend on production infrastructure now goes to the things that set their agents apart: managing context and tailoring the experience to users. Claude Managed Agents is Anthropic's suite of composable APIs for building and deploying production-grade agents, and it pairs a tuned agent harness with production infrastructure. The Applied AI team had seen teams burn development cycles on security, state management, permissioning, and harness tuning. Its observation about the shift toward context and user experience comes from what teams share about their Managed Agents builds.